**Q: Platform engineer here. What will actually be running in my environment for a Claude Enterprise MCP tunnel?**

A few containers from Anthropic's published images, together called the tunnel stack. One deployment of that stack in a cluster or on a host is an install, and a typical install has three parts:

| Part | Job |
|---|---|
| `tunnel-client` (tunnel client) | Opens outbound connections to Anthropic |
| `mcp-proxy` (proxy) | Matches each request's hostname to a route, which points to a Model Context Protocol (MCP) server |
| `setup` (setup component) | Creates the proxy's server certificate and the certificate authority that signs it |

Your tooling depends on where the stack runs: Helm for Kubernetes, Docker Compose for a Linux host.